**Summaries of progress are fine, but what if my agent has to show the user a verbatim code snippet halfway through a long run?**

Give Claude Sonnet 5.5 a tool whose job is to send the user a message. The progress-update `thinking` blocks that the model produces between tool calls give you a summary of each note, which doesn't suit content the user must see word for word, such as a code snippet or a question the model needs answered.

Two details make the tool work well. Instruct the model to reserve it for that kind of exact content only. Also declare it in the very first Claude API request of the session, even if it won't be needed until much later, so that the `tools` list (`Tools` in C# and Go) stays the same throughout.